**Our shared config has a "no reasoning" mode that sends `thinking: {"type": "disabled"}`. What does that mode become on Claude Opus 5.5?**

It becomes a lower effort level. Claude Opus 5.5 always runs adaptive thinking, and you cannot turn it off. A request with `thinking: {"type": "disabled"}` gets a 400 error at all five effort levels.

Effort is the primary control for how much Claude Opus 5.5 reasons and what a request costs. Drop the disabled setting and choose a level in the Messages API request:

```json
{
  "model": "claude-opus-5-5",
  "output_config": {"effort": "low"}
}
```

If your config also has a heavy mode at `xhigh` or `max`, give it a large `max_tokens`. That value is a hard limit on total output, which counts thinking and response text together.